**Q: So I just typed a quick question about a trial into the Clinical Trial Forecast skill and never mentioned who the report is for or what I'm deciding. What does it assume?**

A: Defaults cover both. The Clinical Trial Forecast skill, in Anthropic's anthropics/life-sciences repository, keeps these settings in the `report` field of its `project.json` configuration. The `decision` is yours if you state one; otherwise it is what an investor or sponsor would decide on the forecast. The `audience` is "drug-development decision makers and clinical-development specialists" unless the request names another. The field also holds `goal` (what the forecast is for), `scope_note` (what the report covers and leaves out), `flip_criteria` (what evidence would change the forecast materially) and `sections`.